# Questions from MCP Implementers About SEP-1319

**My MCP server was written against the older specification structure. Does SEP-1319 break it?**

No. SEP-1319, a Model Context Protocol (MCP) proposal, changes how the specification document is organized and deliberately keeps the on-the-wire format as it was. A client or server that complied with the old structure still complies with the new one, with no changes required.

**Who notices the change, then?**

The main impact falls on developers who read the specification and on tools that parse it to generate code or documentation. They meet a different layout: the data structures that RPC methods take as `params` or return as `result` should be standalone, named schemas, which the method definitions reference.

**Can I implement MCP from the text of SEP-1319?**

Use the current MCP specification and its changelog for authoritative requirements. SEP-1319 has reached Final status, which means it is kept as a historical record of the design as it was accepted. Protocol changes made after finalization are not reflected in it.

**The current specification differs from a definition shown in SEP-1319. Which one wins?**

The current specification does. The proposal's text shows the accepted design and is not updated afterward, and the changelog is the other place to consult.

**How do I cite the proposal?**

Its full title is "Decouple Request Payload from RPC Methods Definition". The number is 1319, the type is Standards Track, and the pull request is #1319. The author is @kurtisvg, the creation date is 2025-08-08, and the sponsor field reads None.